Ask first whether the job ever leaves the webpage. If everything happens inside pages and involves acting on them, Claude can work from both page structure and screenshots, which is what the browser use tool on Claude Platform provides. If the job needs an entire desktop, browser use is the wrong fit. The tool for that case sees only screenshots and acts only through coordinates, and it is called the computer use tool.